Writing a prompt prefix into the Claude API's cache does not require generating any text. A developer who wants the first real request to skip the delay of a cache miss can have the API process the prompt ahead of time, save it at the `cache_control` marker, and return immediately. The cost is an ordinary cache write, reported under `cache_creation_input_tokens`, with no output tokens on the bill. The call can go out once when the app starts or repeat on an interval. The setting that triggers this pre-warm is `max_tokens: 0`.